**We pointed our service at Claude Sonnet 5.5 and kept `thinking: {"type": "disabled"}` in the request. Now every call fails with a 400. Did this model lose the ability to skip thinking?**

It can still skip thinking, under a different type name. The Claude API error spells out the change:

```text
To turn thinking off on this model, send "thinking": {"type": "between_tools"} instead of {"type": "disabled"}. The model does not think before responding. The short updates it writes between tool calls come back as thinking blocks.
```

Claude Sonnet 5.5 takes `"between_tools"` in place of `"disabled"`. Update the request, keeping effort at `high` or lower:

```json
"thinking": {"type": "between_tools"},
"output_config": {"effort": "high"}
```

Expect `thinking` blocks that carry the short updates written between tool calls.